A sailing-school assistant gives Claude two functions. One returns the current wind speed, and the other returns whole chapters of a harbour guide. Students ask many follow-up questions, and the developer wonders which output is worth keeping ready for later requests.

The harbour chapters are the better candidate. With the SDK tool runner (beta), which runs tools and loops for you, adding `cache_control` to a tool result enables prompt caching on it, so subsequent API calls can use the cached result. This is particularly useful for tools that return large amounts of data, such as document search results.

In the Python SDK, mark the result before it goes to Claude:

```python
for message in runner:
    tool_response = None
    if message.stop_reason == "tool_use":
        tool_response = runner.generate_tool_call_response()

    if tool_response is not None:
        for block in tool_response["content"]:
            if block["type"] == "tool_result":
                block["cache_control"] = {"type": "ephemeral"}
        runner.append_messages(message, tool_response)
```

This loop marks every `tool_result` block. Appending the modified response stops the runner from appending the original.